A long web page whose ending is missing from Claude's reply in Claude Code, or that Claude reports as only partly read, can be continued: on Claude Code v2.1.290 or later, tell Claude to fetch the page's next part. How much gets read depends on who makes the fetch. The first 100,000 characters are read when Claude calls WebFetch directly, while complete reading of pages up to roughly 48,000 characters is the behavior of the built-in `web-fetch` subagent.